Thinking that Claude produced in turn 1 may still be present in the input of turn 5, provided the model's default on the Claude API is to keep previous thinking blocks. Seven models from two families are among those with that default. Three are Fable models: Claude Fable 5, 5.1 and 5.2. Four are Mythos models: Claude Mythos Preview and Claude Mythos 5, 5.1 and 5.2.